"Expected a list, got an object," reports the decoder in a bike-share operator's import job. Its author assumed that a cloud Claude conversation would arrive as a bare array of messages.

The Compliance API remote session messages endpoint (Claude Enterprise only), `GET /v1/compliance/apps/sessions/remote/{session_id}/messages`, wraps the messages in an object with three keys. `session` is an envelope of metadata about the session, `data` is the array of messages, and `next_page` is `null` on the last page. The job should loop over `data`, where one element has this form:

```json
{
  "id": "csev_01HjKmNpQrStUvWxYzAbCdE2",
  "role": "user",
  "created_at": "2026-07-01T17:04:05Z",
  "content": [{"type": "text", "text": "...", "truncated": false}],
  "sent_by_user_id": null,
  "content_unavailable": false
}
```

`content` is itself an array of blocks, so the words sit in a block's `text` field and not directly on the message.